Hannah put log messages such as "Processing request" into her Python tool server, using the standard `logging` module. Running under Claude for Desktop, the server has no terminal window, and she wonders where the messages end up. A teammate who found a long log file assumes every line is a failure.

Claude for Desktop saves the stderr output of each Model Context Protocol (MCP) server in a file named `mcp-server-SERVERNAME.log`, where `SERVERNAME` is the server's name. Python's `logging` writes to stderr, so her messages land there, under `~/Library/Logs/Claude` on macOS or `~/.config/Claude/logs/` on Linux.

The teammate's assumption is mistaken. A stdio server must never write to stdout, because that corrupts its JSON-RPC messages, and it may send all of its logging to stderr. These files can therefore hold routine messages as well as errors.